# Case study: a spreadsheet assistant after its move to a self-hosted Claude Managed Agents server

A finance tool lets users upload sales data, has a Claude Managed Agents agent build a workbook with the prebuilt `xlsx` skill, and calls the Messages API to write a one-line title for each job. The team repointed its single SDK client at a self-hosted server and met four changes.

**The stored agent ID.** The configuration still held IDs from the hosted service. A self-hosted server runs its own database, which holds nothing at first and has no import path for hosted resources or past sessions. The team created the agent, skills, vault credentials, and memory stores again, then swapped the new IDs into the client.

**The skill.** The server refused the recreated agent because it named `xlsx`. The prebuilt `docx`, `pdf`, and `pptx` skills are refused in the same way. The team took the skill's source from https://github.com/anthropics/skills, uploaded it as a custom skill, and had the agent use that.

**The uploads.** Sending the sales data failed until the Files API was set up on the server. Three conditions then shaped the design. A screen that let users fetch their original upload was dropped, since clients can't download uploads even after setup. Workers started by the team would get no files. The deployment ran on Kubernetes, where sandboxes receive files only when copying is also turned on, so the team enabled it.

**The titles.** Messages API calls returned `404`, as does every API outside Managed Agents on this server. The team added a second SDK client for them, which can target either the Claude API or the server's inference provider.